Mei lost an afternoon to tests that kept failing until she realized they all shared one database. She does not want a later Claude session on this repository to chase the same puzzle.

Findings like hers are what the claude-md-improver skill's update guidelines call gotchas and non-obvious patterns. The skill ships in Anthropic's CLAUDE.md Management plugin, and its guidelines recommend adding such notes to the project's CLAUDE.md file because doing so prevents repeating debugging sessions. Their illustrative example includes a case like hers:

```markdown
## Gotchas

- Tests must run sequentially (`--runInBand`) due to shared DB state
- `yarn.lock` is authoritative; delete `node_modules` if deps mismatch
```

The first line names both the requirement and its cause, shared database state. Mei adds her own finding under a Gotchas heading in the same brief form.